**Troubleshooting `GET /v1/compliance/organizations/{organization_id}/settings`**

`GET /v1/compliance/organizations/{organization_id}/settings` in the Claude Compliance API returns the same 404 body for a bad ID and for an endpoint that is not enabled, so diagnosis goes by elimination. Start by verifying the `organization_id` against List organizations. If the ID is known to be good and the 404 persists, the remaining explanation is that the settings endpoint is not enabled for your parent organization. At that point, contact your Anthropic representative.